Two translation mappings, dict-to-object and function-map, were put to the test by one short stretch of code in the run1-toml stress test. Anthropic's code-migration kit was being dogfooded on toml 0.10.2, a Python-to-TypeScript migration, and the chosen file, encoder.py, offered a dispatch table covering both. That table is named dump_funcs and spans lines 135 to 141.